**Teaching an error handler about one specific 503**

An error handler in a podcast-trivia generator pages the on-call engineer for every server error. It went off during a test run, just after the team pointed a Claude Platform workspace at a bucket in their own cloud account. The Messages API had answered with a 503 and the code `storage_not_ready`.

The team was confirming customer-owned storage for Enterprise Frontier Safeguards (EFS, in beta), which keeps a workspace's Sealed Safety Data in that bucket. On Claude Platform, Messages API requests to the workspace can return this error during that confirmation, and the response is to try again in a minute.

The developer changes the test script so that a 503 with `storage_not_ready` waits a minute and resends the request. The requests carry no sensitive data and use a credential for that workspace.